After a reorganization, a telecom company's admin script renames teams in its Claude organization. Some renames succeed, while others return 400 with the same key and the same code.

The difference may lie in where each group came from. In the Claude Enterprise Admin API, every group has a `source_type`:

- `"direct"`: the enterprise created the group itself, in claude.ai organization settings or through the Admin API. These groups support every group endpoint.
- `"scim"`: the identity provider, the system that manages company logins, provisioned the group. These groups can be read but not modified.

Renaming a SCIM group, deleting it or changing its membership returns 400, because the identity provider owns it. The script should list groups with `GET /v1/organizations/rbac_groups`, check `source_type`, and send changes only for `"direct"` groups.